A company that serves Claude to its own customers through Amazon Bedrock may want retained prompts and responses to sit in customer-controlled storage. The Anthropic program that provides this is Enterprise Frontier Safeguards (EFS). In EFS terms, the serving company is a "platform" and the customers it serves are "end customers." The offering applies to the Claude models that are covered by EFS.